Predeclared templates serve as a security mitigation in MCP Apps, an optional extension to the Model Context Protocol (MCP). A server declares its interfaces in advance as `ui://` resources, and hosts can therefore review the HTML content before rendering it. SEP-1865, created on 2025-11-21, proposed this measure as part of its response to UI content arriving from potentially untrusted MCP servers. The proposal is Final and historical, so later protocol changes appear only in the current MCP specification and its changelog.